**Maximum resolution for computer use on Claude Sonnet 5**

Computer use, the capability through which Claude operates a computer from images of the screen, works across resolutions on Claude Sonnet 5. It is not tied to one fixed image size, but it has an upper limit: a maximum resolution of 2576px / 3.75MP, where MP stands for megapixels. Claude Sonnet 5 offers the capability through the `computer_toolset_20260801` toolset and the `computer_20251124` tool version.